`events()` under `client.beta().sessions()` gives a Rust program two views of a Claude Managed Agents (beta) session. `stream(&session.id)` looks forward: it delivers only the events that occur after it is opened. `list(&session.id).auto_pager()` looks back: it reads the session's event history. A lossless reconnect, meaning recovery from a dropped stream without missing events, relies on the two together.

```rust
let events = client.beta().sessions().events();
let mut stream = events.stream(&session.id).await?; // later events only
// history: events.list(&session.id).auto_pager()
```